**Q: Say the same practice problem has to appear in both the lesson plan and the worksheet. How does `k12-lesson-plan-creation` stop the two copies from slowly diverging?**

It keeps only one copy. In the skill's `lesson.json`, content that appears on more than one page is registered once in the `shared` block under a key the author chooses, such as `p1`, and each document pulls it in with a `from_shared` block, so the pages cannot drift apart:

```json
{"type": "from_shared", "key": "p1", "label": "1"}
```

Adding `"label": "1"` renders the pulled text as a numbered item on one line. Within any single document, each key is pulled only once. Content that appears on just one page doesn't need registering and can be written inline.